**Q: Procurement asked me which terms govern the Safety Cases API before we build on it. I told them it's a finished product with its own license. Right?**

Both parts need correcting. The Safety Cases API is documented under Enterprise Frontier Safeguards, and Enterprise Frontier Safeguards is in beta. The API itself, which is part of the Compliance API, is in beta as well.

As for terms, Enterprise Frontier Safeguards is available under your organization's agreement with Anthropic. Examples of that agreement include the Internal use only terms, the Commercial Terms of Service (https://www.anthropic.com/legal/commercial-terms), and the Service Specific Terms (https://www.anthropic.com/legal/service-specific-terms). Point procurement to the agreement that your organization has with Anthropic, and tell them about the beta status.